The key ARN is how a new KMS key is named when you set it as the default encryption of an Amazon S3 customer-owned storage bucket for Enterprise Frontier Safeguards (EFS, beta on Claude Platform). This step is part of changing keys for a setup whose IAM roles were created with your own tooling. The replacement key must also meet the requirements that apply to the bucket's key when you create the bucket and its KMS key with your own tooling.